`tool_choice: type "tool" and "any" are not supported for this model.` is the message in the 400 error that Claude Opus 5.6 sends when a request tries to force a tool call. It signals a breaking change for Messages API code written for Claude Opus 5, 4.8, 4.7, 4.6, 4.5, or 4.1, or for Claude Sonnet 5. The token counting endpoint also rejects such requests with a 400. Setting the `tool_choice` type to `auto` removes the cause.